**Q: What outcomes can a single rule have in the Claude Cookbook moderation engine, and what happens if it can't tell whether the rule even applies?**

The Python function `evaluate_rule(rule, fields, context=None)` in "Content policy enforcement with Claude" has four outcomes. A false `scope` (the condition for where a rule applies) gives `out_of_scope`. Otherwise the `when` condition (the violation) decides: true gives `fired`, false gives `clear`, and undetermined gives `unknown`. When the scope itself can't be confirmed, only a definite pass is safe, so the rule is `clear` if `when` is false and `unknown` in every other case:

```python
w = _eval(rule["when"], fields, rr.trace)
if rr.scope_result is None:
    rr.outcome = "clear" if w is False else "unknown"
else:
    rr.outcome = "fired" if w is True else "clear" if w is False else "unknown"
```